`[runner:warn] checkout hook failed` is the line in a Claude Code self-hosted runner's log that holds the failure detail for a skipped repository. The runner skips a repository that the session only reads from when the `checkout` lifecycle hook, your replacement for the built-in clone and fetch, fails for it. Look for this line when the session's `Skipped` step mentions the checkout hook. Self-hosted environments are in public beta on Team and Enterprise plans.